**Q: Go and Rust setup for Claude on Agent Platform. One install command each?**

Two each. For Claude Models on Google Cloud (Google managed), Go fetches the Anthropic SDK and its `vertex` package, and your code then connects through `vertex.WithGoogleAuth()`:

```bash
go get github.com/anthropics/anthropic-sdk-go/v2
go get github.com/anthropics/anthropic-sdk-go/v2/vertex
```

Both Go paths include `/v2`.

Rust adds the `anthropic` crate with its `vertex` feature, plus `tokio` with two features of its own, and your code uses `vertex::Client`:

```bash
cargo add anthropic --features vertex
cargo add tokio --features macros,rt-multi-thread
```

Authentication works the same way in both languages: the SDK client uses Application Default Credentials. On a development machine you might have to run `gcloud auth application-default login` to set them up.